**The `not_evaluated` status**

`not_evaluated` is a control `status` returned by `GET /v1/compliance/organizations/{organization_id}/security_posture` in Claude's Compliance API. It signals a failed read with two possible causes: either the setting behind the control could not be read, or another setting that decides whether the control applies could not be read. While a control has this status, both its `current_value` and its `attestation` are null.